A mobile developer named Tomás works in two repositories, a payments service and a marketing site. He thinks Claude's automated pull request reviews should dig deeper on the first and run less often on the second, and he wonders who can change that.

In Code Review, the managed service through which Claude reviews GitHub pull requests for a Claude organization, these settings belong to an Owner or a Claude Ship admin. Either one controls two things for each repository: when reviews run and how thorough they are. Because the controls are per repository, the payments service and the marketing site can be set differently. Tomás should take his request to an Owner or a Claude Ship admin in his organization and name the repository, the timing and the level of thoroughness he wants.